Weekly savings reports for a subtitle-translation tool count a request as served from cache whenever the Claude API's miss explanation comes back empty. The reported hit rate looks better than the bill.

The tool uses cache diagnostics, the opt-in server-side comparison of consecutive requests that some platforms offer. A response with `diagnostics: null` says only that nothing diverged between the two requests before the last breakpoint. It does not confirm a hit. Byte-identical payloads can still miss, for instance when a single turn appends more than 20 positions and pushes the previous entry out of the lookback window.

Hits are measured in the response's `usage` object. `cache_read_input_tokens` counts tokens served from cache, and `cache_creation_input_tokens` counts tokens written. The report should take its hit rate from those fields and use diagnostics for locating divergences.